**Tracing a round's dollars back to the rows**

Dollar amounts reported during eval hill-climbing (`/claude-api hillclimb`) on a Claude-powered app start as a per-row value, `cost_usd`. Who calculates it depends on the setup: the full viewer does so when it exists on disk, and otherwise whoever reports the round computes it from current model prices, counting cache writes at 1.25× input. Rates can also be stored in the state file `_state.json`, as in:

```json
"prices": {"my-custom-model": {"in": 2.0, "out": 8.0}}
```

These row costs feed two figures in the status table, `$/run` and `spend`.